**Q: I'm new to trial simulation. When Clinical Trial Forecast diagrams its model, which steps is it supposed to include from start to finish?**

The skill's `sim_finalize.md` prompt (anthropics/life-sciences) tells Claude to cover the whole chain in `flow.json`, the file describing the simulation's stages. It starts with the epistemic draws: the phase 2 estimate and its sampling error, winner's-curse/shrinkage, phase 2→3 retention/attenuation, the control-arm rate, co-primary translation and correlation, a between-trial shock, and population/regimen penalties. Next comes the trial realisation, covering arm sizes, responders, dropout/imputation and the co-primary joint draw. The analysis follows, with its test, alpha, multiplicity and success rule. Program-level combination, operational failure modes and the outputs complete the chain.